**How should I pull the answer out of a Claude response that includes thinking? Position in the list seems unreliable.**

It is unreliable: with thinking, the first content block in a Messages API response isn't always the answer, because thinking blocks come ahead of it. Select by each block's `type`. In Python:

```python
client = anthropic.Anthropic()

response = client.messages.create(
    model="claude-opus-5-6",
    max_tokens=16000,
    thinking={"type": "adaptive"},
    messages=[{"role": "user", "content": "What is 8% tax on $75?"}],
)

for block in response.content:
    if block.type == "text":
        print(block.text)
```

The loop prints only `text` blocks, which hold the answer, and skips `thinking` blocks. It works whether or not Claude thought about the request, which matters because adaptive thinking may do little or no reasoning on a one-fact question.